**`rm` commands that need approval in Claude Code**

`rm`, the shell command that deletes files, came under wider approval checks in Claude Code 2.1.330 on November 20, 2026. More `rm` commands were changed to ask for approval when they are aimed at one of four targets: the root, the home folder, a top-level folder, or the working folder. Where nobody is able to answer the approval request, the command is refused.